**When an identity provider's deactivation request is refused**

An identity provider that tries to deactivate a tenant's only remaining admin or an organization's primary owner in Claude for Government has its request rejected. The remedy is to add another admin or transfer ownership beforehand. For a member with no link yet to their directory entry, a deactivation or an email address change produces an error explaining the step that must come first. Both responses come from SCIM provisioning (directory sync) and were introduced in release 2026.09.16.1.